**Choosing a Claude model whose turns can be resumed**

To continue a paused turn with a resumption token, a request needs a model that supports the Resumable Messages beta. Among Haiku models, the supported one is `claude-haiku-5-5`. Sonnet is covered by `claude-sonnet-5`, `claude-sonnet-5-5` and `claude-sonnet-5-6`. For Opus, the list holds `claude-opus-4-8`, `claude-opus-5`, `claude-opus-5-5` and `claude-opus-5-6`. Mythos has three entries, `claude-mythos-5`, `claude-mythos-5-1` and `claude-mythos-5-2`, and Fable has three as well: `claude-fable-5`, `claude-fable-5-1` and `claude-fable-5-2`.